# Study cards: reach and limits of Compliance API session capture

**Card 1. Who can call the session endpoints?**
Claude Enterprise organizations, and no others. Their compliance reviewers use the endpoints to read session transcripts.

**Card 2. Name the products whose transcripts are covered.**
Cowork, Claude Code, Claude Science, Claude for Microsoft 365, the Claude add-ins for Google Docs, Google Sheets, and Google Slides, Claude in Chrome, Claude Tag, and the new projects experience. Some of this coverage is in beta.

**Card 3. What does `product_surface` `claude_code` indicate?**
It marks Claude Code running on the user's machine, in the terminal, in Claude Desktop, or in an IDE extension. The local session endpoints return these sessions.

**Card 4. What must be true for such a session to be captured?**
The Compliance API must be enabled for the organization, and the user must be signed in with a Claude Enterprise account.

**Card 5. A developer runs Claude Code through Microsoft Foundry. Is the transcript retrievable?**
No. Sessions run through third-party cloud platforms are not returned, and the same holds for Amazon Bedrock and Claude Models on Google Cloud (Google managed).

**Card 6. What changes when an organization has HIPAA readiness enabled?**
The local session endpoints return Cowork and Claude Code sessions only. Captured session content is stored for 30 days.

**Card 7. Which products have an OpenTelemetry-based alternative?**
Cowork has its OpenTelemetry logging, and Claude Code has Claude Code monitoring. For retrieving session content, Anthropic's recommendation is the Compliance API.